JSON outputs and strict tool use are the two features that make up structured outputs in the Claude API. JSON outputs, configured through `output_config.format`, control the format of Claude's response. Strict tool use, switched on with `strict: true`, holds the inputs that Claude produces for a tool to that tool's schema. The first acts on what Claude says in reply, and the second acts on the arguments of a tool call. Neither is available for Claude Fable or Claude Mythos models in a CMEK organization.